**Fill in the blanks: waiting for and reading a Claude message batch in TypeScript**

The Message Batches API processes Claude Messages API requests asynchronously. With `@anthropic-ai/sdk`, a batch is submitted through `client.messages.batches.create({ requests })`, which returns `messageBatch`. Complete each sentence about the steps that follow.

1. The batch is re-fetched with `client.messages.batches.____(id)`.
2. Polling stops when `processing_status` equals ____.
3. A 60-second pause between checks passes ____ to `setTimeout`.
4. Outcomes are read from `client.messages.batches.____(id)` with a ____ loop.
5. The content blocks of a `"succeeded"` result are at ____.
6. The API error of an `"errored"` result is at ____.
7. A validation error has the error type ____.

**Answers.** (1) `retrieve`. (2) `"ended"`. (3) `60_000`. (4) `results`, iterated with `for await`, and the call itself is awaited too. (5) `result.result.message.content`, where only blocks of type `"text"` are printed. (6) `result.result.error.error`, with the key `error` appearing twice. (7) `"invalid_request_error"`; other types are handled as server errors.

Assembled, the answers give this program:

```typescript
let batch;
while (true) {
  batch = await client.messages.batches.retrieve(messageBatch.id);
  if (batch.processing_status === "ended") break;
  await new Promise((resolve) => setTimeout(resolve, 60_000));
}

for await (const result of await client.messages.batches.results(
  messageBatch.id,
)) {
  switch (result.result.type) {
    case "succeeded":
      for (const block of result.result.message.content) {
        if (block.type === "text") console.log(block.text);
      }
      break;
    case "errored": {
      const apiError = result.result.error.error;
      if (apiError.type === "invalid_request_error") {
        console.log(`[${result.custom_id}] Validation error`);
      } else {
        console.log(`[${result.custom_id}] Server error`);
      }
      break;
    }
  }
}
```

As a last step, extend the `switch` with cases for the two remaining result types, `"canceled"` and `"expired"`.